The NDA Triage Report template of the `triage-nda` skill, part of the Legal plugin in Anthropic's knowledge-work-plugins repository, has four parts after its header. A Screening Results table marks each criterion PASS, FLAG or FAIL with notes. Issues Found then covers each problem in the non-disclosure agreement, rated YELLOW or RED. A Recommendation and numbered Next Steps close the report.

```
| Criterion | Status | Notes |
|---|---|---|
| Mutual Obligations | [PASS/FLAG/FAIL] | [details] |
| Definition Scope | [PASS/FLAG/FAIL] | [details] |
| Term | [PASS/FLAG/FAIL] | [details] |
| Standard Carveouts | [PASS/FLAG/FAIL] | [details] |
| [etc.] | | |
```